**Q: If my receiver isn't ready for the first MCP verification challenge, I can just return a retryable status like I would for an event, right?**

That does not work for this request. The MCP Events extension (SEP-3415, created 2026-10-05, Final) has guidance on retryable statuses for webhook event delivery, and it states that the guidance does not apply to the verification challenge sent on a first subscribe. The challenge is the signed POST in which the server sends a nonce for your endpoint to echo as proof that it wants deliveries.

It is answered within the `events/subscribe` call itself, so any non-`2xx` response fails that call with `CallbackEndpointError`. Have the signing secret registered with your receiver before the client subscribes, so that it can verify the signature and echo the nonce in a `2xx` body.